**I'm tightening outbound network rules for our Claude Enterprise MCP tunnel on Kubernetes. If I get a rule wrong, the rollout will stall and the old pods keep working, right?**

No. A change to the tunnel's egress policy, or to any other `networkPolicy` value, applies to the running pods immediately. The old pods are therefore subject to the new rule as well.

If an egress rule is wrong, it cuts the running pods' connections before any rollout check takes place. A command such as `kubectl -n mcp-tunnel rollout status deployment/mcp-tunnel` comes too late to protect you from that. Check the network policy change first, and deploy it only after you have confirmed that the rules are right.